**Q: Do the student handout and the teacher guide from the check-for-understanding skill use totally different HTML setups?**

No, they share one shell. The `k12-check-for-understanding` skill, in Anthropic's `anthropics/k12-teacher-skills` GitHub repository, defines both HTML templates in its `references/output.md` file. Each starts with `<!DOCTYPE html>` and `<html lang="en">`, and each head carries `<meta charset="UTF-8">`, a viewport meta and a `<style>` block.

Within that shell, two things differ: the title and the style rules. The student file uses `<title>CFU: [Topic]</title>` with the base styles plus the student styles. The teacher file uses `<title>CFU: [Topic] — Teacher Guide</title>` with the base styles plus the teacher styles. CFU is short for check for understanding, and `[Topic]` is a placeholder for the check's topic.